Claude in Word, part of the Claude add-in for Microsoft 365, drafts, revises and reformats text in place. It works with comments and tracked changes, and it pulls context from connected sources to ground a draft. A strong example request is "Draft the executive summary based on the body of this memo and the source data referenced in the appendix."